**Q: How is the chief of staff agent's sample hiring report laid out?**

The report, `hiring_decision.md` in the chief of staff agent folder of the anthropics/claude-cookbooks repository, puts its conclusion first. An executive summary states the recommendation, then a table sets current metrics beside post-hiring ones for monthly gross burn, monthly net burn, cash runway and break-even timeline, with an impact column for each. Numbered sections then supply the detail: "1. Total Cost Analysis", "2. Burn Rate Impact", "3. Runway Analysis", "4. ROI Analysis" and "5. Alternative Options Analysis". The company analyzed, TechStart Inc, is fictional, and the numbers are sample data.